A developer maintains a cost spreadsheet for a customer-support bot that reuses a stored product catalog on each question. His formula multiplies the input price by one fixed percentage for reused text, and the estimates went wrong once he added more models.

The prompt caching read price is a share of the base input price, and that share differs by model:

- 2.5% on Claude Fable 5.2, Claude Mythos 5.2, Claude Fable 5.1, and Claude Mythos 5.1
- 5% on Claude Opus 5.6, Claude Opus 5.5, Claude Sonnet 5.6, and Claude Sonnet 5.5
- 10% on other models, such as Claude Opus 5

His spreadsheet needs a rate per model. Claude Opus 5 reads cost $0.50 per million tokens (10% of $5). Claude Opus 5.6 works out to $0.20 (5% of $4), and Claude Fable 5.2 also to $0.20 (2.5% of $8).